**Passing a failed check's findings to Claude**

When a policy script fails after an edit in Claude Code, Claude needs the rule that was broken and the details that the script found. A hook delivers them in three moves: capture the script's output in a variable, echo a description of the rule and that variable to stderr, and exit with code 2. Claude Academy's example does this around `scripts/check-endpoints.sh`, passing the edited file's relative path and testing for failure with `if ! found=$(...)`.

```bash
if ! found=$("$CLAUDE_PROJECT_DIR"/scripts/check-endpoints.sh "${file#"$PWD"/}"); then echo "secure-api-review rule 4: a pii field reaches a log or an error message." >&2; echo "$found" >&2; exit 2; fi
```